# Four mistaken assumptions about dynamic workflows, corrected

In Claude Managed Agents, an agent with dynamic workflows turned on can write a workflow, which is a program that runs many agents and combines their output, and then start a workflow run to execute it. Each statement below is wrong, and the correction follows it.

**"Workflow runs work only on the Claude API."** Three platforms offer them through the Managed Agents API: the Claude API, Claude Platform on AWS, and Claude Models on Google Cloud (Anthropic managed). On each of the three, the status is beta and all models are covered.

**"Turning on `workflows` in the agent's `multiagent` block is all the setup there is."** That setting (`Workflows` in `Multiagent` in the C# and Go SDKs) switches the feature on or off for the agent. The beta header is also required for dynamic workflows and workflow runs, and its value is:

```text
managed-agents-2026-04-01
```

**"Dynamic workflows can never fall under zero data retention."** The general status is that they are not eligible for zero data retention (ZDR), but it carries an exception for self-hosted Managed Agents under Legacy ZDR. The opposite assumption, that dynamic workflows are ZDR eligible in general, is also wrong.

**"The data-handling status concerns only `/v1/sessions`, because runs live in sessions."** It applies to `/v1/agents` and `/v1/environments` as well as `/v1/sessions`. For all three endpoints, Managed Agents is not eligible for HIPAA, and it is not eligible for ZDR apart from the self-hosted Legacy ZDR case.